**Why can't my subagents find the advisor? I called `list_agents` and it isn't there.**

That is expected. In Claude Managed Agents (beta), the advisor is a model that the session's primary thread consults mid-turn for strategic guidance, and the platform doesn't treat it as a subagent. Three things follow from that. The `list_agents` tool leaves the advisor out of its results. The `send_to_agent` tool, which delivers follow-up messages to a subagent, has no way to reach it. Subagents also can't start a consultation, because that ability belongs to the primary thread alone. So there is no setting you missed: the primary thread is the only place in a session where a consultation with the advisor can begin.